The monitoring for a spreadsheet-analysis product alerts only on failed API calls. Its developer assumes that if Anthropic ever revoked a customer's special retention arrangement, errors would show it.

For zero data retention (ZDR) on Claude Platform, that assumption fails. Anthropic can decline or withdraw ZDR for a customer whom the platform marked as eligible, and the workspace for ZDR traffic might keep serving that customer with no error.

The fix is a scheduled job that tracks each ZDR customer's `programs.efs.status` (C#, Go: `Programs.Efs.Status`). The field carries the Enterprise Frontier Safeguards (EFS) name because ZDR and EFS share one mark.

Polling is still incomplete, since the status doesn't show every refusal. Whenever Anthropic tells the platform to stop ZDR for a customer, the platform does so by moving that customer's requests for models under its ZDR terms to 30-day retention.